A data engineer's Claude agent launches a report job that takes eight minutes, waits for it, and then pays noticeably more for the next turn. The cause is the prompt cache's time-to-live (TTL), the limited period for which the processed prompt stays saved. According to Anthropic, the 5-minute TTL counts from the start of the request. If an agent blocks on tool calls or subagent requests that run longer than 5 minutes, the parent's cache expires before the result comes back. The next turn then has to rewrite the cache at 1.25× the normal input price (2× for a 1-hour cache) instead of paying the cheap read price. Anthropic advises avoiding synchronous tool calls and subagents that outlive the TTL, and in cases like hers suggests considering a 1-hour TTL on the prefix.